**Just to confirm my understanding of the math-olympiad plugin: the verifier never gets to read how the solution was found, right?**

Correct. Anthropic's math-olympiad plugin for Claude Code calls this context-isolated verification. The verifier sees only the clean proof and never the reasoning trace, meaning the record of thinking that led to the proof. The reason given in the plugin's README is that a verifier that sees the reasoning is biased toward agreement. With the trace withheld, the verifier has to judge the argument as it is written. Context isolation is one of four parts of the plugin's approach, alongside pattern-armed adversarial checks, calibrated abstention and a final presentation pass.